Before handing server logs to its Claude agent, an incident-triage tool compares each file's size with a limit that it takes from the SDK rather than hardcoding a number. The check worked on 0.x releases of the `anthropic` Python SDK. On 1.x, the module that holds it fails to load.

The cause is a rename inside `anthropic.lib.tools.agent_toolset`: the constant `READ_MAX_BYTES` is now called `DEFAULT_MAX_FILE_BYTES`, and the old name is gone.

```python
# 0.x
from anthropic.lib.tools.agent_toolset import READ_MAX_BYTES

# 1.x
from anthropic.lib.tools.agent_toolset import DEFAULT_MAX_FILE_BYTES
```

It is a pure rename, so the module path stays the same and only the identifier changes. Fixing the import is not enough by itself. Every reference to `READ_MAX_BYTES` breaks, including the comparison in the triage tool's size check and any fully qualified use elsewhere in the project.